Getting help, passing along feedback and talking through a project with other builders are common needs for people who work with the Claude Agent SDK. Anthropic points those developers to a community on Discord for all three. It can be joined through anthropic.com/discord, and it is called the Claude Developers Discord.